**Am I right that Mutiny's design eval checked for clichéd layouts, not only whether the colors matched?**

Yes. Mutiny, whose Claude-powered agents build branded sales assets, scored outputs in its creative evaluation on several axes: brand alignment, typography, color usage, imagery, layout, and whether the output avoided common design tropes. That last axis is the check you have in mind. The team uses vision capabilities to measure brand quality across those axes, and Anthropic's case study reports that Mutiny still relies on the same process as it iterates on the product.